**Pacing an unattended agent across many requests**

An agent that runs on Claude Platform with nobody watching may make many requests for one task, while `max_tokens` covers only one response at a time. What fits this case is a token count spanning the whole loop and visible to the model as it shrinks, so the model can pace itself. The feature that provides this is the task budget: one allowance, shared by all of the loop's requests.